**Can the help desk promise a complete transfer?**

A support lead is preparing an announcement for colleagues who are moving to Claude from another AI tool. His draft says, "Everything your old assistant knew will carry over." That sentence promises too much.

Claude's memory import is the right feature for bringing memory from other AI providers, and it is available for Free, Pro, Max, Ultra, Team and Enterprise plans on the web and Claude Desktop. However, memory imports are experimental and still in active development, and at this stage Claude may not always successfully incorporate imported memories. The warning applies to both the new and the legacy memory experience. A more accurate announcement tells colleagues to view the result in **Settings > Your Claude** by selecting "Manage" next to **Your memory**, and to add any missing information there.